**Hackathon handout: getting Claude into your project quickly**

Welcome, teams. Find your stack below and add the matching Anthropic client SDK, the official client for the Claude Messages API in that language.

**Python.** Use `anthropic` from PyPI, latest `2.25.0`. You get both a synchronous and an asynchronous client, plus Pydantic models.

**Ruby.** The gem on RubyGems is also named `anthropic`, and its latest version is also `2.25.0`. It brings Sorbet types and streaming helpers.

**TypeScript.** Add `@anthropic-ai/sdk` from npm, latest `1.25.0`. It supports Node.js, Deno, Bun, and the browser.

**PHP.** The Packagist name is `anthropic-ai/sdk`, which is the npm name without the leading `@`. Its latest version is `1.25.0` as well, and it is built around value objects and the builder pattern.

**Starting from code that uses the OpenAI SDK?** Anthropic's OpenAI SDK compatibility lets you use Claude through the OpenAI SDK surface instead of calling the Messages API directly. Understand what you are choosing. It is one of Anthropic's libraries and integrations, the packages and compatibility layers that present Claude inside another framework's API, and those are not general-purpose Messages API clients. A team that wants such a client should pick an SDK from the list above.

**Checking for newer releases.** The numbers printed here can fall behind. Anthropic publishes the latest versions of the client SDKs and of the `ant` command-line tool as JSON at `https://platform.claude.com/docs/sdk-versions.json`. Open that address or fetch it from a script before pinning a dependency.